**Bringing an existing OpenTelemetry destination into Terraform**

An Anthropic organization may already have an OpenTelemetry destination, an OTLP/HTTP endpoint to which workspace spans are exported. To manage it with the public-beta Anthropic Terraform provider, take its destination ID (`tdst_...`) and pass it to `terraform import`, which imports it into an `anthropic_beta_telemetry_destination` resource. For a resource declared like this:

```terraform
resource "anthropic_beta_telemetry_destination" "example_beta_telemetry_destination" {
  endpoint_url = "https://gateway.example.com"
  workspaces   = { all = {} }
}
```

the matching command is:

```shell
terraform import anthropic_beta_telemetry_destination.example_beta_telemetry_destination '<destination_id>'
```

The name `example_beta_telemetry_destination` is only a sample, and the real ID replaces `<destination_id>`.